**Q: I assumed the advisor tool's `max_tokens` is one pool that all advisor calls in a request draw from. Is it? And what values can I use?**

It is not a pool. In the Messages API, `max_tokens` on the advisor tool definition (type `advisor_20260301`, beta) applies independently to each call that the executor model makes to the advisor model. With a cap of 2048, three advisor calls in one request may each produce up to 2048 tokens, and a long first call takes nothing away from the others.

As for the range, the smallest allowed value is 1024. The upper limit is the advisor model's own output cap, and setting anything above it returns a 400 error.